**Q: Won't the Claude API trim it for me if a bash tool command prints thousands of lines?**

It won't. The API doesn't truncate tool results, and an oversized request is rejected. Your application should shorten large output before placing it in the `tool_result` block, which prevents token limit issues. This Python helper does it by line count:

```python
def truncate_output(output, max_lines=100):
    lines = output.split("\n")
    if len(lines) > max_lines:
        truncated = "\n".join(lines[:max_lines])
        return f"{truncated}\n\n... Output truncated ({len(lines)} total lines) ..."
    return output
```

With the helper's default of 100, it keeps the first 100 lines and appends a note giving the original number of lines. Output at or under the limit is returned unchanged.